**My preserved-thinking test has been green since day one, which makes me nervous. What would make it go red on purpose?**

Break the prefix deliberately: the prefix is the content before a thinking block, which the Claude API checks for changes. Run a session through your own code against a model with preserved thinking, such as `claude-opus-5-6`. On every request, send the beta header `thinking-binding-controls-2026-08-01` and set `thinking.block_binding.prefix_mismatch_behavior` to `"drop_block"`, which makes the response list all invalid blocks rather than stop at the first.

Next, introduce one change, for example a `system` prompt that only the third request carries. That response's `input_transformations` array should list the thinking blocks located after the change. If it lists none, confirm that the history you sent actually holds a thinking block.